**Any traps when merging email settings into an existing config for self-hosted Claude Managed Agents? Ours is already long.**

Watch for duplicate blocks, which fail in two different ways. If the settings file ends up with two `console` sections, the server doesn't start. When a `console` section exists, add the `url` key to it rather than pasting a new section:

```yaml
console:
  url: https://cma.example.com
```

Kubernetes has a quieter problem. Given two blocks with the same name, Helm keeps only the last one and shows no error, so a second `server` block would replace the first. Put the `mail` and `console` settings under `config` inside the `server` block that you already have.